# Choosing a minimum Anthropic Go SDK version: five scenarios

Each team below needs one capability from the December 2026 releases of anthropic-sdk-go and wants the lowest version that has it.

**An agent whose turns stop early.** The team wants the client to carry on. Pin 2.27.0 (2026-12-22) or later. It added `betaresumption.WithResumes` and `ResumeIf` for continuing such a turn, and it made threads and tool runners resume stopped turns.

**A command-line tool with a size target.** Version 2.23.0 (2026-12-16) reduced the SDK's binary size overhead by 59% in basic programs. If the tool uses the `vertex` package, 2.25.0 (2026-12-18) is the better floor, since it introduced `vertex.NewClient` for smaller binaries.

**A provisioning job that sets `safeguards_storage` on a Workspace.** The value `none`, which is for zero data retention, was added in 2.25.0.

**A plugin manager leaving beta.** Plugins and plugin marketplaces became available outside beta in 2.22.0 (2026-12-14). Callers that stay on the beta methods are affected too: those methods stopped sending the `ce-plugins-2026-09-01` header, which the API no longer needs, and the method that writes an installation setting was renamed from set to update.

**A finance dashboard.** The answer depends on the data. Chat and session tags in the usage and cost reports, and Claude Meetings in their product filter, need 2.22.0. Filtering by Claude Science needs 2.25.0, as do connector file upload and download counts in user analytics and the per-user tagged request count in the analytics users report.